A price-comparison site asks Claude to read a retailer's product page and summarize it. The developer also wants to show shoppers the text behind the summary, so her backend downloads the same page a second time.

With Claude's web fetch tool, which retrieves webpages and PDFs from given URLs, fetched web content is returned in the API response. In a streamed Messages API response it arrives as a `web_fetch_tool_result` block whose `tool_use_id` matches the earlier `server_tool_use` block:

```json
{
  "type": "web_fetch_tool_result",
  "tool_use_id": "srvtoolu_xyz789",
  "content": {
    "type": "web_fetch_result",
    "url": "https://example.com/article",
    "content": {
      "type": "document",
      "source": {"type": "text", "media_type": "text/plain", "data": "Article content..."}
    }
  }
}
```

Her backend can take the page address from `url` and the text from `source.data`, then drop the second download.